**Briefing: the Propper plugin in the Claude marketplace**

Propper is a plugin listed in the Claude marketplace for creating, sending and tracking agreements for e-signature, meaning that the parties sign electronically. Its listing names four jobs that follow the life of a document:

1. Generating documents from templates.
2. Placing signature fields on them.
3. Routing them for signing.
4. Monitoring their status.

The plugin contains two kinds of components. One is the Propper connector, which connects to `mcp.propper.ai`. The other is a set of skills, each aimed at one part of agreement work. The skills listed for Propper include:

- `agreement-starter-pack`
- `agreement-workflows`
- `build-gen-template`
- `compare-contract-versions`
- `embed-signing-in-your-app`
- `extract-contract-dates`

Most of these names point to a task, such as building a template or comparing two versions of a contract. The `agreement-workflows` skill is described differently: the listing calls it "Shared vocabulary for agreement work". That vocabulary includes recipient roles, which say what part each person who receives an agreement plays, and signing order, which is the sequence in which they sign. It also includes the confirmation wording that is required before two kinds of action: anything that emails a signer, and anything that destroys data. These terms bear directly on the plugin's routing job, since routing an agreement for signing involves its recipients and the order in which they sign.